**Does a successful plugin upload mean the content was checked and approved? I thought bad plugins got rejected on the spot.**

Only some problems are rejected immediately. On `POST /v1/organizations/plugins` in the Claude Enterprise Plugins API, an upload that breaks the upload requirements fails with `400`, and a request body over 200 MB fails with `413`. The content scan is a separate check that finishes later. When content scanning is on, a successful create returns before any verdict exists:

```json
{ "content_scan": { "status": "processing", "assessment": null, "reason": null } }
```

The verdict arrives asynchronously. To read it, fetch the plugin later with `GET /v1/organizations/plugins/{plugin_id}`. The `assessment` is set once `status` is `completed`.